Filling in the settings for a new Zoom chat bot, an IT administrator named Owen cannot find the bot's address anywhere in his app's pages, and he hits the error "Bot JID not found". The Bot JID is the identifier of the bot in Zoom Team Chat. According to the Team Chat troubleshooting guide in the Zoom plugin for Claude, in Anthropic's knowledge-work-plugins repository, this error means the Chatbot feature is not enabled for the app. Owen goes to Zoom Marketplace → Your App → Features and toggles Chatbot on. The guide says the Bot JID will then appear in the Bot Credentials section, where Owen can read it and add it to his bot's settings.